The Claude's connectors tab, found at Organization settings > Claude Tag > Claude's connectors, is where an admin adds the Notion connector for Claude Tag. The steps are to click Add, select Notion, fill in the connect form, and click Connect to save. The first credential added for a service from this tab is on in every workspace and channel as soon as it is saved, so narrower reach has to be considered beforehand.